Five ways of integrating with Zoom Contact Center are sketched as goal-and-flow outlines for developers: notes for agents that follow engagement switching, a web chat campaign, native mobile chat and video, a router that picks a channel in campaign mode, and a softphone embedded in a CRM through Smart Embed. These outlines make up the high-level scenarios file of the contact-center skill in the Zoom plugin, which sits under `partner-built/zoom-plugin` in Anthropic's knowledge-work-plugins repository on GitHub.